The risk-assessment skill belongs to the Operations plugin in Anthropic's GitHub repository anthropics/knowledge-work-plugins, where it is defined in the file `operations/skills/risk-assessment/SKILL.md`. Its stated purpose is to "Systematically identify, assess, and plan mitigations for operational risks." The Operations plugin that contains it is a business operations plugin designed primarily for Cowork, Anthropic's agentic desktop application, and it also works in Claude Code.